An Anthropic plugin marketplace belongs either to the organization or to one member as a personal marketplace. For a personal marketplace, the member's User ID is found at `owner.user.user_id`. An organization-owned marketplace is represented by `owner.organization`, under which no fields are listed. Both nested attributes sit inside `owner`, a read-only attribute of the Anthropic Terraform provider's `anthropic_beta_plugin_marketplace` data source.

```hcl
data "anthropic_beta_plugin_marketplace" "personal" {
  marketplace_id = "marketplace_..."
}

output "member_id" {
  value = data.anthropic_beta_plugin_marketplace.personal.owner.user.user_id
}
```